Tracking student progress, navigating course materials and lectures, and creating interactive user interfaces were jobs that one personalized AI tutor handled through tools connected to Claude. Anthropic featured the case on May 30, 2024, when tool use became generally available across the Claude 3 family. The tutor was Spark.E, from the AI-native learning platform StudyFetch.